# Issue thread: "Is my chat mixed up with someone else's?"

**Reporter:** I use your note-taking assistant. Halfway through a chat, it showed a 400 error beginning with `messages.1.content.0` and saying "Invalid `signature` in `thinking` block. The block is bound to a different conversation." Whose conversation?

**Maintainer:** Thanks for reporting it. When this error appears in an app you don't maintain, the right response is to start a new conversation and tell the maintainer, and you've done the second half. The wording doesn't point to another person. Our app calls the Claude API with `claude-sonnet-5-6`, which has preserved thinking, and the API's prefix check looks only at the content ahead of a thinking block. It doesn't compare users or sessions. Please paste the full text, because the message can go on to name what changed and some other errors look similar.

**Maintainer, later:** I ran `claude update` and then `/claude-api preserved-thinking-migration` in Claude Code inside our repository, which helps find where code makes the change. Searching by hand was the fallback. Our code rewrites the `system` prompt whenever the user switches notebooks.

The fix is to become append-only: we'll send the notebook switch as an update at the end and leave earlier content as it was. Until that ships, fresh conversations can get the error too.

Chats saved before the fix will still contain the change. For those, we'll store `thinking.block_binding.prefix_mismatch_behavior: "drop_block"` with the chat and send it on each later request, along with the beta header `anthropic-beta: thinking-binding-controls-2026-08-01`, because the API doesn't remember the setting. It drops the invalid thinking so the request succeeds, though it can cost more and affect output quality and latency.